**Your tool finished: which ID links the output to the request? (Ruby)**

A custom tool in your Ruby application has produced some text, and the Claude Managed Agents (beta) session needs to know which call it belongs to. The link is the requesting event's own id, a value beginning with `sevt_` taken from the `agent.custom_tool_use` event. Place it in `custom_tool_use_id`, wrap the text in a content block, and post both as a `user.custom_tool_result`. This step assumes a permitted call: `ask` needed confirming before execution, and `deny` means no execution and no reply.

```ruby
# event: the agent.custom_tool_use event; output: text from your tool
client.beta.sessions.events.send_(
  session.id,
  events: [{type: "user.custom_tool_result", custom_tool_use_id: event.id,
            content: [{type: "text", text: output}]}]
)
```